Anthropic holds SOC 2 Type II and ISO 27001 certification, as it states on its page for Claude for Financial Services. The company also sets out a data policy tied to specific plans: on Team and Enterprise plans, Anthropic does not train its models on customer data by default. That statement names only those two plans and describes the default setting.